**I just installed Anthropic's data plugin and I'm a bit lost among the commands. In what situations should I reach for /explore-data?**

The explore-data skill, part of the data plugin in anthropics/knowledge-work-plugins, names four occasions in its description. The first is encountering a table or file that is new to you. The second is checking null rates and column distributions. The third is spotting data quality issues, such as duplicates or suspicious values. The fourth is deciding which dimensions and metrics to analyze, where a dimension is a categorical attribute used for grouping or filtering and a metric is a quantitative value used for measurement. In each case the skill profiles the dataset so you can see its shape, quality and patterns.